The seed assessment in the `ai-governance-legal` plugin of Anthropic's claude-for-legal repository is a prior impact assessment that the user provides during setup. The plugin takes its impact assessment format from that document. If no seed assessment was provided during setup, the plugin uses a baseline structure instead. Re-running setup with a reference assessment improves on that baseline.